**Decision guide: `/usage`, `/doctor` or `/feedback` in Claude Code**

Three commands answer three different questions, and each gained detail in releases from May 2026.

**Choose `/usage` when the question is what consumes your limits.** Claude Code 2.1.149 (May 22, 2026) gave the command a breakdown by category. It covered skills, subagents and plugins, and it showed cost for each MCP server. A person who suspects that one MCP server is expensive can compare its figure with the others.

**Choose `/doctor` or `claude doctor` when the question is why Claude Code has not updated.** Version 2.1.153 (May 28, 2026) made two related changes. When an npm global install could not auto-update, Claude Code displayed a notice, and `/doctor` listed the fixes. The notice was one-time, so `/doctor` is the place to go if it was missed. Separately, `claude doctor` started to show how the last update attempt ended.

**Choose `/feedback` when something went wrong in the conversation and needs reporting.** In 2.1.149, reports began to include the conversation that took place before context compaction. An issue from early in a long session became easier to triage as a result.

| Question | Command | Version and date of the change |
|---|---|---|
| What drives my limits usage? | `/usage` | 2.1.149, May 22, 2026 |
| How do I fix npm auto-update? | `/doctor` | 2.1.153, May 28, 2026 |
| How did the last update go? | `claude doctor` | 2.1.153, May 28, 2026 |
| How do I report an earlier issue? | `/feedback` | 2.1.149, May 22, 2026 |